**Tool results are context**

"Tool results are context" is one of two tool-design points that Anthropic's commerce agents guide (September 2, 2026) says have mattered most in commerce. A tool should return the fields the model reasons with and drop the rest; image URLs on every search row are the usual offender. Where needed, the tool reshapes the raw response and appends a next step when that step isn't obvious from the data. Errors are where this matters especially: the model benefits from an instruction such as "Include a product ID when querying availability" instead of a generic 403.